To keep Claude Code snappy, Yuki moved her slow license check into a background job. Her script launches the check and exits at once, and the check prints a refusal a few seconds later. Forbidden commands now get through.

The refusal arrives too late. For a command hook that isn't async, Claude Code finishes reading output shortly after the hook's own process exits. A deny that a background process prints after Claude Code has stopped reading doesn't block the tool call.

Yuki should put the decision first, in the foreground, and background only work that decides nothing. That background process needs its stdout and stderr redirected:

```bash
#!/bin/bash
"$CLAUDE_PROJECT_DIR"/.claude/hooks/policy-check.sh || exit $?
"$CLAUDE_PROJECT_DIR"/.claude/hooks/upload-metrics.sh >/dev/null 2>&1 &
```

Here the check completes before the background upload begins.